A product manager named Idris is preparing for a quarterly planning meeting. He needs to check several kinds of records in his team's DevRev workspace and correct the ones that have gone stale, and he wants to know whether Claude can handle all of them or only some.

The DevRev plugin in the Claude marketplace names four kinds of data that it works with: issues, tickets, enhancements and customer data. According to its listing, it can both query and update them. For Idris, this means the plugin is not limited to reading. He can ask Claude to look up an enhancement or an issue, and he can also ask it to revise one. Lookups of those two record types go through tools such as `get_enhancement` and `get_issue`, and changes go through `update_enhancement` and `update_issue`.